Engage is the fourth stage of the Zoom Phone lifecycle described in the Zoom plugin's phone skill; the plugin is partner-built and published in Anthropic's knowledge-work-plugins GitHub repository. During Engage, the app starts calls and SMS through `zp-make-call` or `zp-input-sms`. It also receives events back: the `zp-call-*` events, `zp-sms-log-event`, and optionally AI, contact and notes events. Engage follows Initialize UI, the stage in which the Smart Embed iframe is loaded and handlers are registered.